To position participant video on a Retina or HiDPI screen in Zoom Layers API immersive mode, where the app controls where each feed appears, coordinates and sizes are scaled by the display's pixel ratio. A 640 by 480 feed becomes `640 * dpr` by `480 * dpr`, and its `x` and `y` are multiplied too, while the stacking order `zIndex` stays unscaled. The Zoom plugin in anthropics/knowledge-work-plugins takes `dpr` from `window.devicePixelRatio`, with 1 as the fallback.

```javascript
const dpr = window.devicePixelRatio || 1;
await zoomSdk.drawParticipant({
  participantUUID: uuid,
  x: 100 * dpr, y: 100 * dpr,
  width: 640 * dpr, height: 480 * dpr,
  zIndex: 1
});
```